A plant owner approved a quote on Monday. On Wednesday the customer pushed back, the figures were revised, and a junior salesperson asks whether the new version can go straight out because the first one was already signed off.

Under the quote-build skill in Claude for Manufacturing, it cannot. The skill states that nothing reaches a customer without the estimator releasing it: the quote is drafted, shown with its cost basis, and sent by a person. This release is the fourth approval gate in Chain 1, the plugin's gated sequence that leads to a quote, and it sits at step 11. Every revision passes through that same gate, because, in the skill's words, "A second version of an approved quote is not pre-approved." The revised quote therefore goes back to the estimator, who releases it and sends it.